A regulatory affairs specialist is comparing how American and European authorities worded their decisions on similar medicines, and she wants particular passages rather than whole files. RegulatoryCore, the approvals collection in the Amass Connector for Claude, is organized down to that level. According to the Amass listing in the Claude marketplace, RegulatoryCore holds 7K+ FDA and EMA approvals, backed by 466K+ parsed document sections. Those sections come from labels, SmPCs, EPARs, review documents and regulatory history. The two figures count different things: 7K+ is approvals, and 466K+ is pieces of the documents behind them. The connector offers `search_amass_regulatorycore_records` and `get_amass_regulatorycore_record` for records, and `get_amass_regulatorycore_document_section` for a document section.